How can a bot tell that it merely repeated its own denial from a case where an approval got there first? For Claude Enterprise spend limit increase requests, which are members' requests for a higher limit, the response answers it. A 200 carrying the existing resource comes back for a request that was already `denied`. A rejection comes back for one that was already `approved`, marking a conflict and not a retry. The Spend Limits API endpoint with this behavior is `POST /v1/organizations/spend_limit_increase_requests/{id}/deny`, called with the `write:spend_limits` scope on an Enterprise Admin API key.